Setting `budget` to `null` when updating a Claude Managed Agents session removes its session budget, the hard cap on spend at list prices. The resulting `session.updated` event reports the removal by carrying `budget: null`; no separate flag exists for it. The operation is one-way, and the session can never be given a budget again. Anyone who still wants a limit in place should change the cap to a new value and leave the budget attached.